**Code review: a streaming chat handler using the Claude Python SDK**

The submitted handler streams a reply from the Claude API. In it, `client` is the SDK client, `model` is a model name, `messages` is the conversation, and `send_to_client` is the application's own function for pushing data to the chat window.

```python
stream = client.messages.create(
    model=model,
    max_tokens=1000,
    messages=messages,
    stream=True
)

for event in stream:
    send_to_client(event)
```

**Comment 1: the handler forwards every event.** A stream contains several event types, and the chunks of generated text are carried by the ContentBlockDelta events. Their content is what users should see. As written, the chat window also receives events that only mark where a message or block starts and stops.

**Comment 2: hand-written filtering is unnecessary here.** The SDK's `client.messages.stream()` exposes `stream.text_stream`, which automatically removes everything except the text content. It replaces manual event parsing when the goal is to display a reply.

**Comment 3: nothing is kept for the database.** This application saves each reply, and the handler never assembles one. Calling `stream.get_final_message()` once the text loop has finished, within the same `with` block, returns the complete message.

Suggested revision:

```python
with client.messages.stream(
    model=model,
    max_tokens=1000,
    messages=messages
) as stream:
    for text in stream.text_stream:
        send_to_client(text)

    final_message = stream.get_final_message()
```

In this version, users receive text in real time, and `final_message` holds a complete message object for storage, further processing, or other application logic.